Jun's team is good at spotting endangered accounts and bad at doing anything about them. The list gets presented, everyone nods, and nobody knows who is supposed to call whom. As head of customer success, he ends up writing a second document to assign follow-ups.

One extra line in Claude Cowork removes that second document. His renewal risk audit prompt already asks Cowork to score each account renewing in the next 90 days red, yellow, or green on product-usage trend, recent sentiment, and open exec commitments. He adds this:

```
for every red, suggest the next action and who runs it
```

The audit now also serves as the save plan, the plan for keeping at-risk customers. Each red account carries a suggested next step and a suggested person to run it.